**Do I need to log in to Synthflow just to ask Claude how one of its features works?**

No. The Synthflow plugin for Claude includes a docs-search connector, and with it Claude can look up Synthflow setup and features without you signing in. The plugin's marketplace listing makes the no-sign-in statement about this connector specifically. It ships in addition to the plugin's main connection, which links Claude Code to the Synthflow AI voice-agent platform through Synthflow's hosted MCP server, and in addition to the two skills, call-review and prompt-review.